# Design note: an internal dashboard for a Claude Enterprise organization

The dashboard shows spending, members' saved instructions and plugin versions. It also edits Claude Tag Bundles. Four platform behaviors shape the design.

**Spending tables.** The `model`, `product` and `context_window` columns are nullable. The Claude Enterprise Analytics API and the Usage and Cost Analytics API can both return `null` there for data dated November 1, 2026 (UTC) onward. We also reload November and December 2026 and replace the old rows. Since December 22, 2026, certain costs show up during the month and no longer wait for it to close, so earlier snapshots may be lower. The difference is labeled as timing, since these are not new charges.

**Saved instructions.** The beta user preferences endpoint of the Compliance API has, since January 5, 2027, held back instructions for some members who were in a domain claim or began moving personal account data into an organization. They look as if they have none, even after saving new ones. The panel therefore says "none returned".

**Plugin versions.** Under a change dated January 7, 2027 that reaches organizations gradually, a Git-synced update to a member-owned plugin can wait for its content scan while the member stays on the version they have. Our Plugins API code must stop equating the newest version with the served one, and the logic that looks for failed updates in the scan result needs revising.

**Claude Tag Bundles.** The Claude Tag API endpoints for a Bundle's service credentials and its allowed or blocked domains are in beta for Claude Enterprise organizations. Calls need the `experimental-claude-tag-2026-10-21` beta header. An existing Enterprise Admin API key with the `write:claude_tag` scope is able to make these edits.